# Worked example: keeping findings current during a rolling study in Claude Cowork

Priya is running an onboarding study with interviews on most weekdays. She has already had Claude Cowork synthesize the first transcripts in her folder, Research / Onboarding-Study-Q2, into a findings doc. Now she wants the doc to keep pace with new sessions.

**Capturing her method as a skill.** In the same task, she spends a few minutes telling Claude her own rules, such as her taxonomy and her quote format. Then she writes:

```
Make what we've done in this task so far into a skill called /interview-findings.
```

She reviews the resulting skill and saves it if Claude hasn't done so already. From then on it runs with her standards.

**Giving the product team one link.** A findings doc goes stale as soon as the next round of interviews arrives, so she asks for an artifact:

```
Publish those themes as an artifact for the product team. Keep a "what shifted since last round" note at the top.
```

The artifact is refreshed by re-running the skill or by scheduling it.

**Scheduling the refresh.** She could open Scheduled in the sidebar, but she asks Claude instead:

```
Set up a scheduled task for weekdays at 6pm: check Research/Onboarding-Study-Q2 for new transcripts and re-run /interview-findings, updating the findings doc and noting which themes moved.
```

**The condition she has to meet.** Her study folder is on her own computer. For Claude to access it during the scheduled task, the computer must be on and awake with the Claude desktop app open.